**When a newer Claude model barely improves accuracy**

If accuracy hardly changes after an upgrade to a current Claude model, the prompt may be what is holding it back. That happened in a measured migration whose prompt was long and heavily dated: cleaning up the prompt recovered over ten times the gap, while the upgrade alone did almost nothing. The same migration with lightly planted leftovers showed a gap of roughly 2×, so older prompts produce larger multiples. The cleanup behind these gains is the prompt audit.